The `type` field of the Claude API's `OrganizationRateLimitValue` object is a string that identifies the limiter type, the kind of organization rate limit that the object describes. Anthropic's reference gives two sample values for it, `requests_per_minute` and `input_tokens_per_minute_cache_aware`. Both are offered as examples of limiter types, and the object's numeric `value` field holds the limit configured for whichever type is named.

```
requests_per_minute
input_tokens_per_minute_cache_aware
```